"I only wanted her off the menu-translation project," says the lead of a restaurant-ordering app, after a colleague disappeared from the company's Claude Platform organization altogether. The cause was a dropdown left at its broadest setting.

On the Members page of the Claude Console (`platform.claude.com/settings/members`), the **Workspace** dropdown controls what **Remove member** does. While it shows **All**, the action takes the person out of the organization. With a single workspace selected, the person leaves only that workspace.

To take someone off one project:

1. Choose that workspace in the **Workspace** dropdown and check that it no longer reads **All**.
2. Open the **More actions** menu (three dots) at the end of the member's row and select **Remove member**.
3. Confirm with **Remove**.

Organization admins and billing members can't be removed from a workspace while they hold those roles.